Writing a parser for a newsroom's usage dashboard, Ingrid needs to know exactly what Claude's response records for a single ordinary round of generation, and which values might be empty.

In the Claude beta Messages API, `usage.iterations` holds one entry per sampling iteration, and the ordinary kind is `BetaMessageIterationUsage`, identified by `type: "message"`. It carries `input_tokens` and `output_tokens`, both numbers. `cache_creation_input_tokens` (input tokens used to create the cache entry) and `cache_read_input_tokens` (input tokens read from the cache) are numbers that default to 0. Two fields can be null: `cache_creation`, a `BetaCacheCreation` object, and `model`, a `Model`.

An entry with illustrative counts and both nullable fields empty looks like this:

```json
{
  "type": "message",
  "cache_creation": null,
  "cache_creation_input_tokens": 0,
  "cache_read_input_tokens": 0,
  "input_tokens": 1200,
  "model": null,
  "output_tokens": 300
}
```